**Q: Zapier for Real Estate: which other tools, and how does it connect?**

The connection is through Zapier. The Zapier for Real Estate plugin's listing in the Claude marketplace says that it works through Zapier with seven products: Brivity, Sierra Interactive, Wise Agent, BoomTown, Real Geeks, Homebot and Fello. Those seven are named separately from Follow Up Boss, kvCORE and Lofty, the three products in which the listing says the plugin works real estate leads and deals. A brokerage that uses BoomTown or Real Geeks, for example, will find its tool among the seven.